**I'm building a dashboard from Claude's OpenTelemetry traces. How do I pick out tool executions and tell which tool ran?**

Filter on `gen_ai.operation.name` equal to `execute_tool`. The Claude API and the Anthropic SDK set that value on all three kinds of tool span, the spans that record one use of a tool: `anthropic.tool_use`, `anthropic.mcp_tool_use` and `anthropic.custom_tool_use`. Group by `gen_ai.tool.name`, which holds the tool's name, for example `bash`.

Two cases need care. On spans that the API emits, an MCP tool's `gen_ai.tool.name` leaves out the MCP server's name. On Managed Agents, when the connection to the MCP server failed, `gen_ai.tool.name` is the name that the model generated, and it appears only on spans with Full content.